**Learning the essentials of the Claude SDK**

Getting an API key, working with model parameters, writing multimodal prompts and streaming responses are among the essentials of working with the Claude SDK. Anthropic teaches them in a course that it suggests taking before the other four in its anthropics/courses repository on GitHub. That opening course is called Anthropic API fundamentals.